**Q: Checking before I set up a custom Claude Code skill: `SKILL.md` is the only file the folder must have, and everything else is extra?**

Yes. In the skill layout that the claude-automation-recommender skills reference shows, `SKILL.md` holds the main instructions and is the one item marked required. The directory sits under `.claude/skills/` and can bundle supporting files as well:

```
.claude/skills/
└── my-skill/
    ├── SKILL.md           # Main instructions (required)
    ├── template.yaml      # Template to apply
    ├── scripts/
    │   └── validate.sh    # Script to run
    └── examples/          # Reference examples
```

Here `template.yaml` is a template for the skill to apply, `scripts/` holds scripts to run such as `validate.sh`, and `examples/` holds reference examples.